**`using Anthropic.Models.Beta.Messages;` on its own (Anthropic C# SDK)**

`using Anthropic.Models.Beta.Messages;` imports the types for the beta Messages endpoint of the Claude API, and it is safest as the only Messages import in a file. Some of its types have no `Beta` prefix, `MessageCreateParams` among them. If `using Anthropic.Models.Messages;` is added as well, those unprefixed names become ambiguous and the compiler reports error CS0104.

```csharp
using Anthropic.Models.Beta.Messages;   // safest: this namespace only
// using Anthropic.Models.Messages;     // adding this line causes CS0104
```